**Claude wrote a mod, but nothing loaded and no prompt appeared**

In Claude Code v2.1.287 or later, three situations keep a Claude-written mod (an event-handling plugin) from loading, with no question asked:

1. No one can approve it. The session uses `dontAsk` mode, or it's the `claude -p` run writing the mod in a mode that asks first.
2. The session is interactive and you haven't accepted the trust prompt for the directory.
3. Mods are disabled by your organization's managed settings, by `disableAllHooks`, or by launching with `--safe-mode` or `--bare`.